A developer runs a writing assistant for crime novelists on Claude Opus 5.5. When a safety classifier refuses a request, her backend catches the refusal and resends the same messages to a second model, which means maintaining her own retry loop.

Server-side fallback, a beta on the Claude API and on Claude Models on Google Cloud (Anthropic managed), moves that retry into the API. The API tries the refused request on another model and hands back a single response. She sends the beta header `server-side-fallback-2026-07-01` and adds a `fallbacks` field to her Messages request:

```json
"fallbacks": "default"
```

With `"default"`, the refusal's category picks the model, following routing that Anthropic sets. She could instead list one to three permitted fallback models, which run in order. The header alone does nothing without the field, and only a safety classifier's refusal starts a retry.